During a code review, Arjun asks what happens when the same notification arrives twice and a different server handles the repeat. The code is the Vercel self-hosted sandbox quickstart in `anthropics/claude-quickstarts`, where a Vercel Function starts sandboxes in response to Anthropic's `session.status_run_started` webhook.

The function deduplicates deliveries on the event ID. It keeps that record in the function instance's memory and tracks "handled" and "in flight" events separately. The quickstart calls this best effort, because Vercel may serve a retry from another instance, and that instance has its own memory. Nothing depends on the deduplication, though. Claiming a work item, the queued unit that represents a session to run, is atomic on the server, so correctness rests on the claim and not on the in-memory record.